**Can my app see what step Claude is on during a long Agent SDK run?**

*I'm building a small dashboard on the Claude Agent SDK and want to show users how far along the agent is. Do I have to parse Claude's prose to guess?*

Prose parsing isn't needed. When a Claude Agent SDK session has the task-tracking tools (`TaskCreate`, `TaskGet`, `TaskUpdate` and `TaskList`, or `TodoWrite`), Claude maintains a written todo list and changes each item's status while it works. Every change arrives in the message stream as a structured tool call, which your code can read to write an activity log or to draw its own progress view. These tools are on by default only for Claude Opus 4.7, Claude Sonnet 4.6, Claude Haiku 4.5 and earlier models. Any other model needs an opt-in, such as `CLAUDE_CODE_ENABLE_TODO_TOOLS=1` in the `env` option.